**Slash commands and company branding in Cowork**

Cowork's slash commands began launching with structured forms in Anthropic's February 24, 2026 update. Anthropic said the change makes running a workflow such as "generate report" or "dashboard" feel as intuitive as filling out a brief. The same update brought company branding throughout Cowork, including a redesigned home experience tailored to the user's organization.